**Repositories cannot reopen denied paths in Claude Code's sandbox**

A path denied in managed settings, in user settings or through `--settings`, along with anything beneath it, cannot be reopened for sandboxed Bash commands by a repository once the organization restricts repository entries. Network paths are disregarded as well, and so is any path whose wildcard is something other than a trailing `/**`. The restriction takes Claude Code v2.1.285 or later, managed `sandbox.enabled` at `true`, and either `sandbox.allowUnsandboxedCommands` at `false` or `sandbox.network.allowManagedDomainsOnly` at `true`. The repository setting these three rules filter is `allowRead`.